A freelance consultant maintains a booking tool for a dental clinic, and the tool is connected to Claude.ai. He hears that part of the sign-in lookup was retired and worries that the simple setup he built, with login details published at the top level of the domain, was retired too.

It was not. The draft deprecation announcement in the anthropics/claude-ai-mcp repository removes one thing, effective January 8, 2026: the path-aware fallback, in which Claude.ai appended an MCP (Model Context Protocol) server's path to the OAuth metadata URL when Protected Resource Metadata (PRM) discovery failed. The draft says two other mechanisms "remain unchanged." One is root-based discovery at `/.well-known/oauth-authorization-server`. The other is the set of default endpoint conventions, `/authorize`, `/token` and `/register`. A server that relies on either of these, as the consultant's does with root-based discovery, is not depending on the removed lookup.